**Can Claude Cowork pick up new campaign briefs by itself each morning, without me kicking it off?**

Yes, with a scheduled task. There are two ways to create one: ask Claude to set it up, or open Scheduled in the sidebar. A request to Claude could read:

```
Set up a scheduled task for every weekday at 9am: check Content for new briefs and run /draft-content on each, writing the full content set to a campaign subfolder.
```

Every weekday at 9am, the task checks the Content folder for new briefs and runs /draft-content, the Marketing plugin's drafting skill, in your customized version. The blog, landing page, emails and ad copy for each brief are written to a campaign subfolder.